**Correct file, slower edit**

A one-line fix to a long configuration file comes back right, yet the step took longer and consumed more output tokens than the fix would suggest. The likely reason is that the model regenerated the entire file. Claude Fable 5.1 does this more than Claude Fable 5. The end result usually matches what a targeted edit would give, and the extra cost disappears for short files or near-total changes. The behavior is called a whole-file rewrite.